A new content lead, three days into a job at a software firm, asks Claude for brand guidelines but attaches nothing. He doesn't yet know where the company keeps its materials. The guideline-generation skill in Tribe AI's Brand Voice plugin for Claude Cowork covers this case in its first step, identifying and classifying sources.

If no sources are available, the skill tells Claude to check whether a discovery report exists from a previous `/brand-voice:discover-brand` run. It also tells Claude to check `.claude/brand-voice.local.md` for known brand material locations. Its third instruction is to suggest running discovery first:

```
/brand-voice:discover-brand
```

That command starts brand discovery, the plugin feature that searches across a company's platforms for brand materials. The report it leads to can then serve as the primary input for the content lead's guidelines.